A header reading "step 2 of 5" tells a reviewer which of Claude's file edits is on screen, and a row of numbered cells, the current one highlighted, shows all the steps. The pane also carries the edited file, the tool, the tally of lines added and removed, and a brief red and green diff. Navigation uses buttons labeled Prev, Next and Close. This one-edit-at-a-time view is the pane drawn by the Replay Theater mod for Claude Code.